A release engineer runs an in-house remote server that needs her package registry token, stored in `NPM_TOKEN`. Referencing it in the header sends nothing, and she is tempted to paste the raw token into the config file her team commits.

Pasting isn't necessary. Claude Code reads covered credentials, such as `NPM_TOKEN` and `ANTHROPIC_API_KEY`, as empty in the `url` and `headers` of a remote MCP (Model Context Protocol) server, which keeps a project's `.mcp.json` or a plugin from forwarding them. To hand one over deliberately, she copies its value into an environment variable with a name of her choosing, say `RELEASE_SERVER_TOKEN`, and references that:

```json
"headers": {
  "Authorization": "Bearer ${RELEASE_SERVER_TOKEN}"
}
```

A name outside the covered set expands as written, so the server receives the token.